**Troubleshooting for MCP maintainers: handling a security report**

These entries cover mistakes that a maintainer in the Model Context Protocol (MCP) project can make after receiving a vulnerability report. CRA stands for the EU Cyber Resilience Act.

**Situation: you are about to email steward@linuxfoundation.org yourself.**
Only the Core Maintainer or Lead Maintainer who was notified contacts the Linux Foundation CRA steward and continues to work with the steward, which lets the project speak with one voice. Other maintainers do not make direct contact. Reporters, for their part, must use a private advisory.

**Situation: you learned of active exploitation and plan to tell someone once the patch is ready.**
The notice is due immediately. Notify a Core Maintainer or Lead Maintainer in `#security-disclosures` on Discord and keep fixing in parallel. The reverse error counts too, since notifying never replaces the fix. The same rule holds for severe incidents, a compromised release process being one example.

**Situation: the vulnerability is real, but nothing shows that it has been exploited.**
Without evidence of exploitation, a vulnerability is not a CRA escalation event. Handle it through the fix and the advisory.

**Situation: your SDK is patched and you want to publish, but other SDKs share the flaw.**
Maintainers who receive a report coordinate the fix and advisory across every affected SDK so that the advisories come out together.

**Situation: the SDK only does what the specification says.**
Raise the matter with the specification maintainers, because the root cause is in the specification.

**Situation: the advisory needs a CVE identifier.**
CVEs for MCP are assigned through GitHub's CNA (CVE Numbering Authority).